If Claude Code rejects a plugin marketplace address typed as `gitlab.example.com/your-group/your-marketplace.git`, the cause is that it took the bare text for GitHub's `owner/repo` shorthand. Both `/plugin marketplace add` in a session and `claude plugin marketplace add` in the shell take the same sources, so the remedy is to write the address in full: either as an SSH address in the form `git@host:path`, or as a URL that begins with `https://`.